A developer writing a live captioning helper for a lecture hall notices that one stalled call to Claude can hold up the queue for minutes. The cause is a default in the Anthropic Rust SDK (in beta): a request times out only after 10 minutes, far longer than a caption stays useful.

The `timeout()` method changes that limit, and it works at two levels. On `ClientBuilder` it becomes the default for all requests from that client. Chained onto one call before `.await`, it applies to that request alone.

```rust
// Every request from this client: one minute
let client = ClientBuilder::from_env()
    .timeout(Duration::from_mins(1))
    .build()?;

// This request only: 20 seconds
let message = client
    .messages()
    .create(params)
    .timeout(Duration::from_secs(20))
    .await?;
```

The captioning service can keep one minute as its general limit and give the urgent caption calls 20 seconds.